An interface designer is writing instructions for a model that must operate his app's editor. Some outputs have to match an exact format, while others should be imaginative. He wonders whether one model can be asked for both.

Cove, a visual AI workspace built on Claude models, faced the same tension. Co-founder and design lead Andy Szybalski said Cove's prompt is complex because the large language model needs access to many commands for manipulating the workspace, such as creating cards (the units of content on Cove's canvas), editing text and adding columns to tables. "We need to be very prescriptive about syntax in some places while requiring extreme creativity in others," he said. "Finding a model that excels at both was crucial." Cove selected Claude, with Claude 3.5 Sonnet editing workspace items and generating new content.